`SessionStart` hooks in the TypeScript Agent SDK can fill five optional fields in `hookSpecificOutput`. Three are strings: `additionalContext`, `initialUserMessage` and `sessionTitle`. `watchPaths` is an array of strings. `reloadSkills` is a boolean that triggers a re-scan of the skill and command directories after the `SessionStart` hooks complete, which makes skills that the hook installed available in the same session.

```typescript
const output: SyncHookJSONOutput = {
  hookSpecificOutput: {
    hookEventName: "SessionStart",
    sessionTitle: "...",
    reloadSkills: true,
  },
};
```